**Q: Does Claude act on its own in the Intuit Accountant Suite connector, or do I approve things?**

You decide. In the Intuit Accountant Suite connector, the user chooses which actions Claude can take on its own and which need approval. That choice matters because the connector can change QuickBooks client books, for example by recording bills, payments and adjusting journal entries or by sending invoices. Completed work is recorded in a full audit log, which gives you a record of what was finished. The connector's Claude marketplace listing puts it this way: "Choose which actions Claude can take on its own and which need your approval, with a full audit log of completed work."